An average of 74 percent appears in the team chat each time the tests run for a hiking-trail recommender built on Claude. Its developer wants to raise that figure but cannot tell which questions failed or how many tokens each one used.

Before the `/claude-api hillclimb` flow, which improves an app in rounds against a fixed eval, can begin, the eval has to record more than a total. Every run must save four things for each case:

- the full transcript
- `model`
- `usage`, meaning input, output and cache token counts
- the grade dict

An aggregate score alone does not qualify. The loop depends on reading actual transcripts of failures, and the goal is often lower cost while quality holds, so per-case token counts matter as well. The developer's first task is getting the runner to persist all four fields.